It is release week at a mobile app startup on the Claude Team plan. Jade, the lead developer, has reached her usage limit in the middle of a bug hunt, and the current workaround is to stop and hand her work to a colleague.

The feature that addresses this is extra usage. An organization on a Team plan or a seat-based Enterprise plan can enable extra usage so that team members continue working after reaching their included usage limits. It applies to both Claude and Claude Code, the command line tool for using Claude models in the terminal. With extra usage enabled for the startup, Jade can carry on past her included limit.

Usage-based Enterprise plans, including self-serve Enterprise, are a different case: they have no per-seat usage limits, and consumption is billed at API rates.